**Q: The Zoom interface renders fine in my React Native app, yet I never get into the meeting. I'm guessing duplicate event listeners are to blame?**

The Meeting SDK React Native runbook in the partner-built Zoom plugin for Claude points somewhere else for this symptom. Its fast decision tree links a UI that loads but cannot join to a wrong role, a wrong ZAK, a wrong password field, or invalid meeting data. The ZAK is the credential the runbook associates with host start flows, so check it if the user is starting as host. Listeners attached multiple times belong to a different branch of the tree, the one for random event behavior.